Two colleagues at a travel booking company disagree. Luis prefers the short version of the instructions for their itinerary assistant, and Anneke prefers the long one. Their manager wants evidence before choosing which goes live.

The evaluation tools in the Anthropic Console address this. They let users evaluate prompts against real-world scenarios through two features: automatic test case generation and side-by-side output comparison. Users can also run test suites and grade response quality.

Luis and Anneke generate test cases automatically, run the suite, view the outputs of the two prompts side by side, and grade the responses. Anthropic presents these tools as a way to make data-driven decisions about which prompts to deploy, which is the decision their manager has to make.